An operations engineer at a retailer wants her reporting job to fail with a useful message whenever the expected HTML file isn't there, rather than leaving her to guess what the agent produced.

The Claude Cookbook data analyst agent for Claude Managed Agents handles this in Python with a check before the download. It looks for `report.html` among the session's files and, finding none, raises a `RuntimeError` naming the files that do exist:

```python
outputs = client.beta.files.list(scope_id=session.id, betas=["managed-agents-2026-04-01"])
report = next((f for f in outputs.data if f.filename == "report.html"), None)
if report is None:
    raise RuntimeError(f"report.html not found. Files: {[f.filename for f in outputs.data]}")
content = client.beta.files.download(report.id)
```

The beta header is required to use `scope_id` with the Files API, itself in beta. Only files written to `/mnt/session/outputs/` are persisted, and the mounted input CSV is listed too.